**Checking a spend limit increase request from the terminal**

Reading a spend limit increase request from the command line takes two shell variables, one holding the request's ID and one holding the API key:

```bash
curl https://api.anthropic.com/v1/organizations/spend_limit_increase_requests/$SPEND_LIMIT_INCREASE_REQUEST_ID \
    -H 'anthropic-version: 2026-10-21' \
    -H "Authorization: Bearer $ANTHROPIC_API_KEY"
```

The key is sent as a Bearer token, so the word `Bearer` precedes it in the `Authorization` header. The ID ends the URL on `api.anthropic.com`. This command invokes the Claude API's Get Spend Limit Increase Request endpoint.